`docker-compose.yaml` is where a Docker Compose install of a Claude Enterprise MCP tunnel gets its forward proxy address. Add a line like the following under `environment` for two services:

```yaml
HTTPS_PROXY: http://proxy.example.corp:3128
```

For `tunnel-client`, use the `environment` key it already has. For `setup`, add an `environment` key. Skip `setup` if you deleted that service to use your own server certificate.